The accuracy figure in a slide deck for a Claude-based plant-disease identifier came from twenty extra cases that an agronomist wrote privately and ran once. Asked for the underlying answers, the team finds only a scrolled-away terminal log.

Claude's eval hill-climbing workflow, which improves an app round by round against a fixed eval, forbids this. Each round N has a directory `vN/` holding per-case results in `results.jsonl`, the aggregate in `summary.json`, and transcripts in `traces/`. Any number that will be reported must land in that recorded layout and never only in a run log. The rule explicitly covers privately authored held-out cases, together with their raw results. The agronomist's twenty cases and their raw results belong under the round's `vN/` directory before the figure goes on a slide.